Sixty generated test questions arrived in minutes for a Claude-powered knitting-pattern assistant, and nearly all were as easy as "What is a purl stitch?" The developer had supplied only the system prompt. She has since spent an afternoon asking for harder ones, round after round.

This is the expected result of synthesizing eval inputs, the cases that a Claude app is run and graded on, with no real examples as an anchor. Such sets come out simplistic, and steering them afterwards costs more effort than writing the cases by hand would have. The remedy comes before generation. She writes three to five real examples, adds one sentence on what makes a knitting question hard, and has Claude synthesize variations of those. The `/claude-api build-eval` workflow collects these examples first for the same reason.